Strict tool use, set with `strict: true` on tools in the Claude API, uses the same grammar pipeline as structured outputs, the feature that makes Claude's reply follow a JSON schema. The qualified zero data retention (ZDR) terms of structured outputs cover it too. Prompts and Claude's outputs are not stored, only the JSON schema is cached for up to 24 hours since last use, and restrictions apply to Covered Models.